A text arrives on Devendra's phone while he is loading his van for a plumbing job. It says that a parts delivery is on hold until he pays a small fee through a link. He is in fact waiting for parts, so he cannot simply dismiss it, and he wants to know whether it is genuine and what he should do about it.

McAfee, a scam-detection listing in the Claude marketplace, describes a way to handle this. According to the listing, users share suspicious emails, texts, social messages or links, and they get three things back: instant analysis, clear explanations of the risk, and guidance on what to do next.

Devendra's message falls under two of those four kinds of content, since it is a text that contains a link. With McAfee added to Claude, he shares the text and the link in his chat rather than tapping the link.